# Troubleshooting: a header-checking proxy rejects traffic to the Claude apps gateway

**Setup.** A proxy in front of your Claude apps gateway, the self-hosted service that developers sign in to with SSO, requires a short-lived token in an extra header. Claude Code v2.1.341 or later supplies that header through the script named in the `customHeadersHelper` setting.

**Reproduce the problem.** On a developer machine, run `/login`, then send a prompt. This test confirms whether the proxy accepts the header. After a rejection, look at two things: the paths that the proxy exempts, and whether the script failed.

**Know which requests carry the header.** Claude Code attaches it when signing in, renewing the sign-in, fetching settings, and calling a model. A cloud provider that a developer selects, such as Amazon Bedrock, receives the header too.

**Symptom: browser sign-in breaks.** The proxy has to let the browser's requests to `/device`, `/device/deny`, and `/oauth/callback` through without the header. Add any missing path to the exemptions.

**Symptom: telemetry stops arriving.** Exports to `/v1/metrics`, `/v1/logs`, and `/v1/traces` also need an exemption, so confirm that all three are accepted headerless.

**Symptom: Claude Desktop is blocked while Claude Code works.** Claude Desktop sessions that connect to the gateway through `bootstrapUrl` do not send the `customHeadersHelper` header. A proxy that insists on the header blocks those sessions, so this failure does not point to a broken script.